Choosing among authorized APIs for business reporting involves weighing access, resources, freshness, quotas and data-sharing rights. A connector decision matrix that lays out those five factors is the output of one skill in the API Connections - Automations.app plugin, listed in the Claude marketplace. The skill that compares the APIs and builds this matrix is `api-connector-selection`.